An observability engineer at a game studio added a workspace to a telemetry destination's list and expected to see its traffic arrive. Instead, the spans from that workspace stopped showing up at the destination.

This behavior matches how the Claude API's Add a Telemetry Destination Workspace endpoint works when the list is an exclusion list. The same request, `POST /v1/organizations/telemetry_destinations/{destination_id}/workspaces/{workspace_id}`, has opposite effects depending on the mode of the destination's workspace list. Under `include`, adding a workspace makes its spans start going to the destination. Under `exclude`, adding it makes them stop.

The engineer's destination was in `exclude` mode, so listing the workspace removed it from coverage. Before calling the endpoint, an engineer should confirm which of the two modes the destination uses, since the path and method of the request look identical in both cases.